Ask `claude-opus-5-6` to review a repository in the Claude API's Python multiagent example and you should see it look around with a few bash commands, dispatch the Workflow tool to launch subagents on its own initiative, and merge their reports into one reply. Send a casual or trivial message instead and it should answer alone, because the reminder it received as a mid-conversation system message (available on supporting models and platforms) says to. This pattern is the expected behavior while the session-level switch called orchestration mode is on.